Routing traffic between an Opus and a Sonnet model at version 5.6 needs no separate token limits per model. An input that fits in 1M tokens fits either one, and either can return as many as 128K tokens. There is also no dated full ID to track, since each Active model is listed under one short alias. On the Claude API those aliases are `claude-opus-5-6` for Claude Opus 5.6 and `claude-sonnet-5-6` for Claude Sonnet 5.6.